# Troubleshooting: a prompt caching forecast that overstates read costs

**Symptom.** A spreadsheet predicts $0.40 per million tokens (MTok) for prompt cache reads on Claude Opus 5.5, yet the listed price is $0.20.

**Cause.** The sheet multiplies every model's base input price by 10%. That rate is only the default, and several Claude models have a lower one:

- 2.5% applies to Claude Fable 5.2, Claude Mythos 5.2, Claude Fable 5.1, and Claude Mythos 5.1.
- 5% applies to Claude Opus 5.6, Claude Opus 5.5, Claude Sonnet 5.6, and Claude Sonnet 5.5.

**Fix.** Give each model its own rate.

| Model | Base input / output per MTok | Read rate | Cache read per MTok |
| :-- | :-- | :-- | :-- |
| Claude Opus 5.5 | $4 / $20 | 5% | $0.20 |
| Claude Fable 5.2 | $8 / $40 | 2.5% | $0.20 |
| Claude Sonnet 5.6 | $2 / $10 | 5% | $0.10 |

Claude Fable 5.2 charges twice the base input price of Claude Opus 5.5, but a cached read costs the same on both. Claude Haiku 5.5 is absent from both exception lists, which leaves it at 10%. Its pricing is quoted as "from" $0.10 input and $0.50 output per MTok, so treat those numbers as starting prices and consult the full price list.

**Two related checks for Claude Opus 5.5.**

- *Writes have their own prices.* A 5-minute cache write costs $5 / MTok and a 1-hour cache write costs $8 / MTok. A forecast that counts only reads misses these lines.
- *Short prompts do not qualify.* The minimum cacheable prompt length is 512 tokens, so a 300-token prompt should carry no caching savings in the forecast.